At a game studio, Hana keeps repeating one convention to new hires: gameplay code must get the time from the engine's clock wrapper. She wants the convention respected whenever Claude Code works in the repository, and she wants pull requests that ignore it to be called out.

This is a project-wide rule, so it goes in the repository's `CLAUDE.md`, the project instructions that Claude Code reads for every task, or in an `AGENTS.md` file. Code Review, the Claude Code feature that examines pull requests, reads both kinds of file. When a change clearly breaks a rule written in one of them, Code Review can flag it. The finding isn't tied to one fixed severity; Code Review uses whichever severity level fits the issue. Hana writes the convention once in `CLAUDE.md` and doesn't need a review-only copy for it to be flagged.